**Q: A teammate told me FFmpeg is mandatory for the Zoom Meeting SDK on Linux. True?**

No. FFmpeg is treated as optional in the Meeting SDK Linux reference of the partner-built Zoom plugin for Claude (anthropics/knowledge-work-plugins), where it is listed for video processing. If your app does need it, the reference names four packages: libavformat-dev, libavfilter-dev, libavdevice-dev and ffmpeg. On Ubuntu 22/23 the command is:

```bash
apt-get install -y libavformat-dev libavfilter-dev libavdevice-dev ffmpeg
```

For CentOS 8/9 the reference gives the same four package names through yum, again marked optional:

```bash
sudo yum install -y libavformat-dev libavfilter-dev libavdevice-dev ffmpeg
```